**I put Bash in my subagent's `tools` array in the Claude Agent SDK. That means Bash calls are approved automatically, right?**

No. In an `AgentDefinition`, `tools` is the array of tool names available to that subagent, and listing a tool there doesn't pre-approve it. Auto-approval comes from a separate option on the `query()` call: `allowedTools` in TypeScript or `allowed_tools` in Python. In this TypeScript example, the subagent has Bash available, and `npm test` commands are auto-approved through `allowedTools`:

```typescript
const options = {
  allowedTools: ["Read", "Grep", "Agent", "Bash(npm test *)"],
  agents: {
    "test-runner": {
      description: "Runs and analyzes test suites.",
      prompt: "You are a test execution specialist.",
      tools: ["Bash", "Read", "Grep"]
    }
  }
};
```

Leaving `tools` out doesn't produce an empty tool set. The agent then inherits every tool available to subagents.